# Questions about compaction notices in Claude Code

**I came back from a break and the terminal says `Compacted while idle, before the prompt cache expired`. What happened?**

Idle compaction ran. Claude Code compacted a long conversation that you had stepped away from, which means your next message sends a summary and not the entire conversation. The feature is on by default for qualifying conversations, through the Boolean setting `idleCompaction`, whose default is `true`.

**Does the notice look the same outside the terminal?**

No. In the VS Code extension's chat panel, the notice contains the words `a summary written while you were away`. The desktop app displays that same notice in a row with `Claude Code notice` in its label. When the row or its text isn't visible there, change to the Verbose view mode.

**What about `Resumed from a summary to save usage`?**

That line appears when Claude Code compacted a session that you resumed.

**Can I stop both behaviors?**

One key handles idle compaction and the automatic summary on resume. Add it to a user, project, local or managed settings file:

```json
{
  "idleCompaction": false
}
```

**Is there a way to do it without opening a file?**

From a terminal session on Claude Code v2.1.302 or later, run `/config` and change the **Idle compaction** row. The change takes effect immediately and is stored in your user settings. The same row turns the feature back on.